`cache_control` entries in Claude prompt caching renew themselves whenever they are read. Each entry has a TTL (time-to-live), and a request that hits the entry resets that timer. The reset adds nothing to the bill beyond the read itself, whose price depends on the model. Both TTL settings behave this way:

```json
"cache_control": {"type": "ephemeral"}              // 5-minute TTL (default)
"cache_control": {"type": "ephemeral", "ttl": "1h"} // 1-hour TTL
```